**Q: Our company is winding down and I've been asked to close out our whole Claude Team organization. I'm one of the Owners, so I figured I could just file the request myself. Is that how it works?**

Only if you're the Primary Owner. Deleting an organization's Claude Team or Enterprise plan is handled by contacting Anthropic Support, and a request to delete the account at the organization level must be made by the account's Primary Owner. If someone else holds that role, they need to send it.

The rule differs from deleting a single person. Either an Owner or the Primary Owner can ask Support to permanently delete one removed user's account and data, but the organization as a whole is the Primary Owner's request alone.